Three weeks into a new job, a backend developer is still puzzled by the repository he inherited. He gets tasks done with Claude Code, yet he wants to understand why the code is organized as it is, without stopping to read long explanations. The Learning Output Style plugin for Claude Code offers this alongside its requests for code contributions. During coding sessions it provides educational insights, which are brief explanations on three subjects: codebase patterns, design decisions and implementation approaches. They are formatted in distinct insight blocks, so he can tell the teaching notes apart from the rest of the output. With the plugin installed, the explanations arrive while he is working on his tasks, and they are kept short.